To be thorough, a junior engineer on a ferry-timetable app plans to put every generated login value into the server's first call to Claude, including the long random secret from which the challenge is computed.

That secret stays behind. In Sign in with Claude (beta), the first call is a pushed authorization request to `https://auth.claude.com/v1/oauth/par`, and the secret is the PKCE code verifier. Only the value derived from it is pushed:

```python
import secrets
from authlib.oauth2.rfc7636 import create_s256_code_challenge

code_verifier = secrets.token_urlsafe(64)                   # store in the session
code_challenge = create_s256_code_challenge(code_verifier)  # send in the JSON body
```

The body has `code_challenge` and `"code_challenge_method": "S256"`, and no verifier field. The back end saves `code_verifier` in the user's session next to `state` and `nonce`. It sends the verifier in Step 3, when it exchanges the authorization code with `auth.claude.com` for the ID token.